Testing an incremental claude.ai chat feed for a furniture maker, a QA engineer renames one old chat and drags another into a project. On the next run the moved chat is delivered a second time, while the renamed one never shows up. Both results match how the Compliance API for Claude Enterprise behaves.

With `order_by=updated_at`, a chat reappears ahead of the saved cursor in three cases: it receives a new message, it is moved into or out of a project, or it is deleted in claude.ai. Other edits, such as a rename, are not guaranteed to bring it back, so stored titles may lag.

The feed should process results idempotently, meaning that handling the same chat twice does no harm, keyed by chat `id`. A returning chat with `deleted_at` populated counts as deleted.